**Updating a Claude Tag domain entry: PATCH or PUT?**

*I've built plenty of REST clients, so I wrote my update call as PATCH out of habit. What's the right verb?*

Use `POST` on the entry's own path. In the Claude Tag API (beta, Claude Enterprise organizations only), every domain URL begins with this prefix:

```
https://api.anthropic.com/v1/organizations/claude_tag/bundles/{bundle_id}
```

`POST /domains/{domain_id}` after that prefix updates one entry and returns it. The same verb without an ID, `POST /domains`, adds a new entry and returns that. Reads follow the same split: `GET /domains/{domain_id}` fetches a single entry, while `GET /domains` gives you the Bundle's entries as a paginated list, so your client should handle pages. All of these calls need an Enterprise Admin API key and the Claude Tag API headers.